**Why claude.ai skills and plugins show up in a Claude Code terminal session**

Someone who signs in to Claude Code in the terminal with a claude.ai account may find skills and plugins there that they enabled on that account. The behavior dates from version 2.1.275 (September 17, 2026), which started syncing both kinds of item from the account to terminal sessions signed in with it. Syncing worked on an opt-out basis. A user who did not want the account's skills could set `syncClaudeAiSkills: false`, and one who did not want its plugins could set `syncClaudeAiPlugins: false`.